**Ephemeral sandboxes in Claude Tag**

Claude Tag, which brings Claude into Slack, runs its sessions in ephemeral sandboxes built on the same infrastructure that runs Claude Code on the web. Every Slack thread is given a sandbox of its own. Once a thread goes quiet, that sandbox is released. A later reply in the same thread does not resume the old sandbox; it builds a fresh one.